# Machine-readable marks in content generated by Claude

Anthropic is a signatory of the EU AI Act's Article 50(2) Code of Practice on Transparency of AI-Generated Content. It signed in two capacities: as a provider of generative AI models and as a provider of generative AI systems. Under those commitments Anthropic includes machine-readable marks in content that Claude generates. The marks serve two purposes: they give people a signal about where content comes from, and they help Anthropic comply with its legal obligations.

## Two techniques

Claude marks what it generates or processes in two complementary ways. Text receives an embedded watermark. Files receive Content Credentials (C2PA), which are signed provenance metadata, where the file type and platform support them.

## Which models, and from when

The dividing date is August 2, 2026. A Claude model launched on or after that day supports machine-readable marking at launch. For AI systems launched earlier, the EU AI Act provides a transition period, and Anthropic is adding watermarks to the outputs of Claude models released before the date.

## Where the marks apply

Although the commitment comes from EU law, marking is not confined to the EU. Output from supported models is marked wherever Claude is offered, worldwide. The covered products include Claude Platform (API), Claude, Claude Code, Claude Cowork, and Claude Tag. One exception limits this reach: some platforms or features may not support certain marking types, so a given surface can offer one kind of mark without the other.